When ticket text has no fixed structure and each class is written as a condition instead of illustrated with samples, the usual methods of traditional machine learning show their limits. Such models often have trouble with unstructured data, require extensive feature engineering, and often depend on simple pattern matching or bag-of-words representations. The job calls for a classifier that judges what a support ticket says in context, without strict ontological structures, and that applies condition-based rules well. Claude, used for ticket routing, fits that description.